**My attestation handler throws an exception on any `action` it hasn't seen. A reviewer flagged it. What should it do?**

Emit an event with the fallback values. Anthropic's OCSF (Open Cybersecurity Schema Framework) 1.6.0 mapping for `org_security_control_attestation_updated` activities from the Compliance API covers every `action` outside `attested`, `changed`, `renewed`, `cleared` and `lapsed`. Set `activity_id` to `99` (Other), `type_uid` to `300499`, and `activity_name` to the `action` value. In Python:

```python
KNOWN = {"attested": 1, "changed": 3, "renewed": 3, "cleared": 4, "lapsed": 11}

action = activity["action"]
if action not in KNOWN:
    event["activity_id"] = 99
    event["type_uid"] = 300499
    event["activity_name"] = action
```

Copy the value to `unmapped.action` as well, as you do for known actions.